# From the internal help desk: four tickets and the replies sent

**Ticket: "A member says she saved instructions yesterday, but the Compliance API shows none."**

Her instructions may be withheld. Starting January 5, 2027, the Compliance API's user preferences endpoint (beta) stopped returning saved instructions for some members who were part of a domain claim or who began moving their personal account's data into an organization. Those members look as if they have no instructions, and saving new ones doesn't alter that.

**Ticket: "Our November chat export has fewer files than the chats list."**

Search the export logs for a 400 with `Invalid claude_gen_file_id format`. A bug that lasted until December 11, 2026 caused the Compliance API's generated-file download and metadata endpoints to turn away IDs beginning with `claude_file_`. Retry any IDs you kept. Otherwise, export the chats again and download the files you lack.

**Ticket: "December's Claude Enterprise cost figure is above the one I filed."**

You haven't been charged more. After December 22, 2026, cost and usage reports surface some costs within the month, so November and December 2026 can total higher than copies saved earlier. Request both months afresh and replace the saved rows.

**Ticket: "Who enabled API keys for sensitive actions in our Claude Console organization?"**

Possibly Anthropic. On January 7, 2027, it turned that setting on for most organizations whose API keys had recently performed sensitive actions, such as inviting members, to keep scripts running. Please have an admin review it: the same setting also permits API keys to manage admins.